# Annotated code: one geo pin from creation to removal in Claude Managed Agents

Claude Managed Agents (beta, header `managed-agents-2026-04-01`) stores each agent as a versioned configuration. The Python below creates an agent with an inference geo pin, a setting that fixes where its model requests run, and then loses that pin.

```python
agent = client.beta.agents.create(
    name="Geo-pinned assistant",
    model={
        "id": "claude-opus-5-6",
        "inference_geo": "us",
    },
    system="You are a helpful assistant.",
)

print(f"Inference geo: {agent.model.inference_geo}")

updated_agent = client.beta.agents.update(
    agent.id,
    version=agent.version,
    model={"id": "claude-opus-5-6", "effort": "high"},
)
```

**The `model` argument.** A plain ID string has no room for a pin, so `model` is passed as an object with `inference_geo` beside `id`. The accepted values are `"us"` and `"global"`. A model without support for the setting answers with a 400 error.

**The create call.** The API compares the pin with the workspace's `allowed_inference_geos` list here. It repeats the comparison whenever a session is created from the agent and on each turn of that session, since workspaces depend on these checks for compliance and data residency. Should the list later stop allowing `"us"`, new sessions are blocked and running ones refuse more turns, although the pin was valid when this code ran.

**The print line.** The response's `model` object carries the pin, so `agent.model.inference_geo` holds `us`.

**The update call.** Updating `model` is how a pin is changed or cleared, and this call clears it. A supplied `model` replaces the stored object whole, and this one has no `inference_geo`. From then on, each model request uses whichever default inference geo the workspace has at the time the request is served. To keep the pin, repeat `"inference_geo": "us"` in the object. Only `effort` survives omission, and only while the model `id` stays the same; a new `id` resets an omitted `effort` to that model's default.